**When `clear_at` isn't an option**

A developer may find that turn-scoped system messages aren't available to them. Those are the beta Claude API messages that last until the next user message and can prompt a silent agent for an update in the middle of a tool-calling run. The person on the other end still waits through long turns and needs to hear what the agent is doing. In that situation the developer asks Claude for regular updates ahead of time, and the place to put that request is the system prompt.